Data analysts who want Claude to know how their particular company's warehouse is laid out, what its terms mean, how its metrics are defined and which query patterns are common need that knowledge captured in a form Claude can use. Generating such a tailored data analysis skill from the "tribal knowledge" analysts hold is the job of a meta-skill called data-context-extractor, found in the Data Analyst plugin of Anthropic's anthropics/knowledge-work-plugins repository on GitHub.